`lesson_plan` and `observation_template` are the two teacher documents that `lesson.json` includes at minimum in Anthropic's `k12-lesson-plan-creation` skill. The first follows the subject file's section structure. The second holds how-to-use, look-fors, misconceptions, a `fill_table` (a grid to fill in) for student notes, and the exit-ticket sort. A third document, `student_materials`, is included only when students hold a printed page. A K-2 phonics or oral lesson may therefore have none, while a source-heavy lesson may have it along with a separate `source_packet`.